**smart-auth.md in the fhir-developer skill**

`smart-auth.md` is a reference file in the fhir-developer skill of Anthropic's Claude for Healthcare plugin, published in the GitHub repository anthropics/healthcare at `plugins/healthcare/skills/fhir-developer/references/smart-auth.md`. It describes SMART on FHIR as the standard authorization framework for FHIR APIs, built on OAuth 2.0, and covers discovery, scope syntax, launch context, the authorization flow, backend services and scope enforcement. The plugin as a whole is experimental: it is provided as-is for evaluation against test/sandbox systems and is not validated for clinical use.